**Q: Portal won't let me save my client secret on my published Claude connector listing. Why?**

One cause is that Anthropic already holds an OAuth client for one of your listing's URLs. On a published listing, that blocks you from saving your client secret or request header values until Anthropic removes its client or checks your listing again.

An unpublished listing behaves differently. The developer portal lets you save the secret and header values, but the listing can't go live until Anthropic checks it.

The fix is the same in both cases: email `directory@anthropic.com` with the listing's name and its exact server URLs. Don't put the secret in the email.